Writing prompts that work, and testing them systematically, takes up 6 lessons of the Claude Academy course on using Claude through Amazon Bedrock. Those lessons treat prompting strategies together with evaluation frameworks and systematic approaches to testing. In the course, which is titled "Claude with Amazon Bedrock", they form the module called "Prompt engineering".